**Matching a need to a Claude Code plugin command pattern**

Five needs map to five ways of writing a Claude Code plugin command. Consistent settings across invocations call for a configuration-based command, and standardized output calls for template-based generation. Complex work with multiple steps suits a multi-script workflow, behavior that differs per environment suits an environment-aware command, and persistent data storage suits plugin data management. Anthropic sets out these five under the heading "Plugin Command Patterns" in `plugin-features-reference.md`, a file in the plugin-dev plugin's command-development skill.